**Q: I already have a git worktree set up for a branch. Can Claude Code move into that one? Also, agent worktrees seemed to linger forever after we squash-merged their PRs.**

Both were addressed in Claude Code 2.1.105, released April 13, 2026.

For the first, the `EnterWorktree` tool gained a `path` parameter that switches into an existing worktree (a separate working directory attached to the same git repository). The worktree has to belong to the current repository.

For the second, the cleanup of stale agent worktrees was improved to remove worktrees whose PR was squash-merged. Before that version they were kept indefinitely, which matches the lingering directories you noticed.